**`/autocompact` in Claude Code on the web**

`/autocompact` lets you set a size, and Claude Code on the web began saving that size for most of your later cloud sessions on the same model. The improvement was reported in the Claude Code 2.1.345 notes (December 10, 2026). In a terminal or in VS Code, it needs v2.1.340 or later.